Imagine a custom search tool that answers with a list of article links, in a session where async tools are in use. The agent has received those links, yet they might not be counted among the URLs that appeared in the session. This is the caveat attached to web fetch in Claude Managed Agents (beta, header `managed-agents-2026-04-01`). The feature itself is supported alongside async tools. For any link the agent must fetch, confirm that you expect it, and then supply it through a `user.message` event.